**Showing the upload button only when it will work**

Kofi's study app lets students choose a Claude model and attach lecture slides or whiteboard photos. He wants the attachment buttons to appear only for models that can take those files, without testing each model by hand.

Each model in the Claude Models API (`GET /v1/models`) has a `capabilities` object that maps capability names to support details containing a `supported` boolean. Keys are always present for all known capabilities, though the object as a whole may be null. The simple entries include `batch` (the Batch API), `citations` (citation generation), `image_input` (image content blocks), `pdf_input` (PDF content blocks) and `structured_outputs` (structured output, JSON mode and strict tool schemas). An entry has this shape:

```json
"citations": {
  "supported": true
}
```

Kofi ties the photo button to `capabilities.image_input.supported` and the slides button to `capabilities.pdf_input.supported`.